A game programmer named Idris wrote GPU code for an animated background in his Claude Code mod, `glow`. In the Desktop app's Code tab he sees only the still `Svg` that the `Shader` element wraps, and reduced motion is off on his machine.

One possible cause is that his shader file breaks a rule. Shader files are a subset of TypeScript without `while` loops, recursion, or imports from other files. Instead of guessing, he can let the Claude Code CLI find the problem by running `claude plugin validate` on the mod's directory:

```bash
cd ~/.claude/skills/
claude plugin validate ./glow
```

Idris then fixes the line that the output names. The CLI has its own version number, and one older than v2.1.326 reports `"ui.pointer" is not an event` for a mod that uses that event. `Shader` itself needs Claude Code v2.1.326 or later in the Code tab.